An auction house tidied up its old Claude project labels in spring. Now a cataloguing script that reuses some of them fails with three different codes, and the developer suspects one common cause.

Archiving is the likely link. Claude Platform's Admin API for project tags (beta, header `ce-project-tags-2026-10-09`) works with tag keys, such as "sale", and their values. Three `400` values of `error.details.error_code` can involve something archived:

- `tag_key_archived`: the tag key itself is archived.
- `tag_value_archived`: the key takes any value, but this one is archived on the list that the key keeps. Pick a different value.
- `tag_value_not_on_list`: the key takes only listed values and this one isn't active there. If it's archived, an owner has to restore it. This code also appears for a value that simply needs adding, so check which case applies.